Priya manages a payments team that had an outage on Tuesday. By Friday nobody has written it up, because the job means scrolling through hundreds of chat messages and working out what happened when. She wants a short walkthrough that one of her engineers can follow before lunch.

Claude Academy has a use case for this, called "Draft the incident postmortem." It is aimed at engineering teams, is listed as taking about 10 minutes, and uses Claude Cowork. The result is a timeline, a root cause, and action items, all drawn from the incident channel. The steps are to optionally add the Engineering plugin, connect tools such as Slack and PagerDuty, point Claude at a folder holding the team's postmortem template, and paste in a prompt that asks for a blameless write-up with owners on every action item.